`client.organization.api_keys` is the Python SDK's entry point for monitoring and managing API keys with the Claude Admin API. Its `list` method filters by `status`, such as `"active"`, and by `workspace_id`, a filter that excludes organization-scoped keys. Its `update` method takes an `apikey_...` ID, and passing `status="inactive"` together with `name` deactivates and renames the key in one call.

```python
client = anthropic.Anthropic()

api_key = client.organization.api_keys.update(
    "apikey_01Rj2N8SVvo6BePZj99NhmiT", status="inactive", name="New Key Name"
)

print(f"{api_key.id}: {api_key.name} ({api_key.status})")
```